Mocks from `respx` or `pytest-httpx` miss traffic from `anthropic` Python SDK 1.x unless `httpx` is redirected to the SDK's `httpx2` layer before the mocking libraries and test files are loaded. Under pytest, that timing comes from an early plugin. Register it in `pyproject.toml`:

```toml
[tool.pytest.ini_options]
addopts = "-p tests._alias_httpx"
pythonpath = ["."]
```

Then create the module it names, `tests/_alias_httpx.py`:

```python
import httpx2

httpx2.alias_httpx()
```